Reviewing the weekly export, a Claude Enterprise administrator at an insurer notices that one analyst's personal spending cap is higher than last week. Nobody on the admin team changed it, and he wants to know whether the new figure will last.

The read-only `auto_raise` field answers that. The Claude API's List Spend Limits endpoint, `GET /v1/organizations/spend_limits`, returns it on each limit: it holds the automatic raise on the limit, or `null` if there is none. Only a Claude Enterprise member's per-user limit can have one. The raise is set when the member's spend-limit increase request is approved automatically, and Anthropic reverts the limit some time after the raise's `expires_at`.

```json
"auto_raise": {
  "expires_at": "2019-12-27T18:11:19.117Z",
  "reverts_to": {
    "amount": "50000",
    "type": "amount"
  },
  "spend_limit_increase_request_id": "spend_limit_increase_request_id"
}
```

The endpoint is in beta; send `spend-limit-reads-2026-09-26` in `anthropic-beta`.